The Kubernetes procedure for a settings change on self-hosted Claude Managed Agents runs from the top directory of the installed release's archive:

```bash
helm upgrade cma-server kubernetes/server/chart --namespace cma-server --wait
kubectl -n cma-server rollout restart deployment -l anthropic.com/role=server
kubectl -n cma-server rollout status deployment -l anthropic.com/role=server --timeout=5m
```

Add to the `helm upgrade` line every values file and `--set` value that the servers use now, because Helm can drop any that you omit. The second command restarts the servers, and the third checks the result.